Separate human approval stands between a marketing budget plan and its becoming the default for a workspace. A user working in Claude may have a named plan saved on request, yet a person still has to approve the change of default, and has to do so in the platform itself. This rule applies to the Lifesight connector for Claude, and the approval takes place inside Lifesight.